**Question:** Is checking the model name's prefix a reasonable way to switch a feature on in the Anthropic C# SDK?

**Answer:** It isn't, according to the SDK's contributor guide (CLAUDE.md in anthropics/anthropic-sdk-csharp). Branching on model-name lists or prefixes goes stale at the next launch, and those names don't match the spellings used on Bedrock, Vertex or Foundry, or custom deployment names. The guide's alternatives are to expose an explicit option or to just send the request.

Two accepted precedents exist, and both are exact-match tables mirrored verbatim from the other SDKs: the one behind the thinking-enabled deprecation warning, and the one holding the non-streaming token limits.